The response-side `diagnostics` object is where Claude API cache diagnostics reports its finding. To produce it, the API rebuilds a fingerprint (hashes and token-count estimates) for the new request, compares it with the fingerprint stored for the response named in `diagnostics.previous_message_id`, and describes the first point at which the two diverge. That point can lie in the model, the system prompt, the tools, or the message history. Note the word "first": the object describes the earliest divergence that the comparison finds.